**Java dev here. The Python examples for Claude Managed Agents pass `mount_path`. What's my spelling, and what happens if I leave it off?**

Java calls it `mountPath`, and so does PHP. The C# and Go SDKs capitalize it as `MountPath`. Whatever the spelling, the field sets where a file resource lands under the session's uploads directory in the sandbox.

You can omit it, because the field is optional in Claude Managed Agents (beta). The file is then placed at `/mnt/session/uploads/<file_id>`. Be sure to upload the file under a descriptive name so that the agent can identify it: `march-orders.csv` says what it holds, while `export2.csv` does not.